Logs from every tool at a solar-installation firm flow into one search system, except Claude's. The engineer who runs that system wants a nightly job that pulls in a record of what happened in the firm's Claude organization, and wonders whether conversations and uploads can come along too.

The Compliance API is the interface for this job, because it lets a program read an organization's activity records. Conversations and uploads depend on the kind of organization. Reading chats and files through the Compliance API is an extra capability in Claude Enterprise, where people use Claude apps such as claude.ai.

The API must be turned on first. With a parent organization, it is turned on once there and applies to every linked organization. In a Claude Console organization, which is for building with the Claude API, the job needs a Console Admin API key created after the Compliance API was turned on.